**Background compaction models on the Claude API**

Background compaction, which builds a summary while the conversation continues, is a Messages API beta (header `compact-2026-09-04`). On the Claude API it supports:

- Claude Fable 5.2, Fable 5.1, Fable 5
- Claude Mythos 5.2, Mythos 5.1, Mythos 5, Mythos Preview
- Claude Opus 5.6, Opus 5.5, Opus 5, Opus 4.8, Opus 4.7, Opus 4.6
- Claude Sonnet 5.6, Sonnet 5.5, Sonnet 5, Sonnet 4.6
- Claude Haiku 5.5

The Claude API is the only platform that lists Claude Mythos Preview for this feature.